"Discernment for user experience" is Lesson 7 of the Claude Academy course "AI Fluency for Builders" and takes 15 minutes. It covers three subjects: the user experience (UX) principles that matter most when working with AI, the reason an instruction like "make it look good" produces nothing useful, and the way to close the gap between a critique a builder would give a colleague and a description that AI can execute. The lesson includes a 2-minute segment of the same name, with a summary and a transcript.